**Self-test: Claude Fable 5.2 prompts and harnesses**

**1. A harness edits an earlier turn about once in fifty requests and uses the beta `"drop_block"` value, which discards thinking blocks that the edit invalidated. Will output tokens rise as much as in Anthropic's testing?**
Not necessarily. Anthropic's test dropped earlier thinking on every turn, and Claude Fable 5.2 then thought again and used more output tokens. That is the upper bound. The increase in practice depends on how frequently the harness edits earlier turns, so it has to be measured.

**2. A chat product inherited the two "treat that answer as done" sentences from the Prompting Claude Opus 5.5 guide. When may they stay on Claude Fable 5.2?**
They should go wherever the model is expected to keep re-examining what it said earlier. In other products, first test whether Claude Fable 5.2 still flags its own mistakes with the lines present, and adopt them only afterward.

**3. An agent's notes file holds dozens of warnings, some apparently written by the model itself. What happens to them before migration?**
Cautions whose reason has expired are deleted. Absolute rules are rewritten to state their scope and their reason. The same applies to memory and instruction files. When a system is already stuck, one option is a restart with trimmed memory and notes.

**4. Which writing standard does Anthropic's "Communicating clearly" system prompt text name, and does it want everything in bullets?**
It asks Claude Fable 5.2 to write mostly in the style of ASD-STE100 Simplified Technical English, meaning active voice, short sentences, a single idea in each, and unchanging terms for the same thing. Bullets are for lists of separate items only, and linked ideas belong in a paragraph. It also calls for plain words, full sentences, and no terms or abbreviations coined during the task.